**Should I reflect over Anthropic.dll before writing code against an unfamiliar Claude feature?**

*Old habit: dump the types or read the XML docs until I'm sure of every name.*

Write the code first. With the Anthropic C# SDK, drafting `Program.cs` with a name that follows the SDK's pattern and fixing it from compiler output is more efficient than reflection or XML-doc inspection. Beta types such as `BetaMessage` live in `Anthropic.Models.Beta.Messages`, and properties are the PascalCase form of wire fields, so `stop_reason` becomes `response.StopReason`.

A wrong member name surfaces within seconds as `error CS1061: 'X' does not contain a definition for 'Y'`, whereas a `dotnet run` reflection probe waits on a slow first compile. For a quick lookup of class and property names, search the DLL:

```bash
strings ~/.nuget/packages/anthropic/*/lib/*/Anthropic.dll | grep -i <term>
```

That search does not surface snake_case wire names.